Finding out which model served an assistant turn in a local session is possible from the Claude Compliance API transcript, which repeats the value the underlying Messages API response reported. Expect null for user messages. Expect null as well for assistant messages with a non-null `provenance`, the field that marks content as unavailable, client-asserted or a synthetic marker, because either no model generated that content in the session or the server does not know which one did. The field to read on each `compliance_local_session_message` is `model`.